Which workspace should a credential belong to when you add a customer to Enterprise Frontier Safeguards (EFS) on Claude Platform? Any workspace will do, as long as it sits in the organization through which your customers' traffic runs. The organization is what counts here, and the choice of workspace within it is open. This applies to the calls for user profiles and for the eligibility list, which are known together as onboarding calls.